A bookkeeper closing the month finds two wallets where the ledger and the blockchain disagree. He wants to settle the first with a single entry, and he would rather set up something recurring for the second.

The `tres-recon-gaps` skill in the TRES Finance plugin for Claude Code offers one action for each wish. It calls such a mismatch a reconciliation gap, defined as `calculatedBalance − historicalBalance`, and it resolves a gap in two ways. A one-time plug is made with the `createPlug` GraphQL mutation. An auto gap-fill rule is made with the `createReconciliationGapFillRule` mutation, which takes an interval of `DAILY`, `WEEKLY` or `MONTHLY` along with start and end dates.

On the skill's HTML dashboard, the bookkeeper clicks **↳ Plug** on the first row and **⟳ Auto-fill** on the second. Each button copies a prompt, and he pastes it into the Claude chat to have the corresponding mutation run.